A logistics company has an agent that reconciles freight invoices, and its platform team already runs everything else on its own Kubernetes cluster. The team wants the agent server and the place where tools execute to live on that cluster too, but nobody can find a public download.

Self-hosted Claude Managed Agents fits this goal, and access to it is gated. The team asks its Anthropic account team for access, which includes the download of the release archive. Someone who belongs to a Claude Console organization that already has access signs in to the Console and switches to that organization.

The archive holds two Helm charts, `cma-server` and `cma-sandboxes`, which run the whole stack on the cluster apart from the PostgreSQL database. After downloading the archive, the team extracts it and runs every install command from its top directory. Paths such as `kubernetes/server/chart` are relative to that directory.